The migration steps for moving Claude API calls out of `limited` cloud sandboxes in Claude Managed Agents (beta, header `managed-agents-2026-04-01`) delete one category of key: API keys that another organization owns. Two kinds of key are still present when the steps are finished. One is any key from the session's organization, meaning the organization that runs the session. The other is any key from a trusted organization, which an admin has added under **Trusted organizations for sandboxes** in the Claude Console.